A **`tool_result`** block in Claude Compliance API local session messages holds what a tool invocation returned. Its fields are `name` (the tool that produced the result), `tool_use_id` (the `tool_use` block it responds to, or null), `is_error` (true when the tool reported an error), `content` and `truncated`. The `content` array contains text items only. Non-text items are omitted, which is signalled by `truncated` together with an in-band item-count marker. For shortened text, request the server maximum:

```
GET /v1/compliance/apps/sessions/local/{local_session_id}/messages?tool_result_max_bytes=-1
```